A nightly job that sends prompts to the Claude API from Java may want its log to say what kind of error stopped each call, for example `OVERLOADED_ERROR` or `RATE_LIMIT_ERROR`. The Claude Java SDK supplies that classification on the thrown exception. Put `client.messages().create(params)` inside a `try` block, catch `AnthropicServiceException`, and call `e.errorType()`. The result is an `Optional<ErrorType>`, and the lambda below runs only when a type is present.

```java
try {
    client.messages().create(params);
} catch (AnthropicServiceException e) {
    e.errorType().ifPresent(type ->
        System.out.println("Nightly job error type: " + type));
}
```